Six Zoom WebSocket events concern webinars, according to the event reference bundled with the Zoom plugin for Claude. All share the `webinar.` prefix, which sets them apart from the meeting, recording and user events. One is tied to registrations and is named `webinar.registration_created`; the other five are `webinar.ended`, `webinar.started`, `webinar.deleted`, `webinar.updated` and `webinar.created`.